Some of a freelance developer's clients use chat programs that cannot draw interactive panels. She worries that her new clickable chart tool will break for them and that she will have to maintain a second version.

She doesn't need one. The build-mcp-app skill in Anthropic's mcp-server-dev plugin says MCP app widgets (interactive components rendered inline in chat) are optional at runtime. A tool points to its widget through `_meta.ui`, and hosts that don't support the apps surface simply ignore `_meta.ui` and render the tool's text content normally. Degradation is automatic as long as the tool handler returns meaningful text or JSON, which is the widget's data anyway. Claude then sees that data directly.

To confirm this, the skill suggests running the tool in a host without the apps surface, or in MCP Inspector, and checking that the text content degrades gracefully.